**Four mistaken beliefs about preserved thinking**

Preserved thinking is the check that a replayed `thinking` block still matches the system prompt, tools and messages that preceded it.

**"Using the Claude Agent SDK exempts us."** It does so only while the SDK manages the history and the system prompt supplied to it stays constant. When Claude Code, claude.ai or Claude Managed Agents manages the history, no migration is needed.

**"Every Claude model on every platform works alike."** Only models with preserved thinking run the check. The beta names are shared by whichever platforms offer them, yet the way to supply them varies. Establish whether the code targets the Claude API, Claude Platform on AWS, Amazon Bedrock, Google Cloud Vertex AI or Microsoft Foundry, and check that platform's documentation.

**"An edited request succeeded, so our account is safe."** On Claude Fable 5.1, Claude Opus 5.5, Claude Sonnet 5.5 and Claude Haiku 5.5, a mismatched request without `prefix_mismatch_behavior` might return a 400 and might not. A single success says nothing about what follows. Amazon Bedrock and Vertex AI add a date rule: the 400 applies to accounts and projects that started using Claude there on or after August 31, 2026, and the outcome is uncertain for earlier ones.

**"Leaving the field out keeps us outside enforcement."** Setting `prefix_mismatch_behavior` opts a request in, but omitting it is no opt-out. There are two recommended routes, which are to keep the conversation append-only or to set the field. A harness that takes neither has to handle a 400 as well as a response with no error.